The team behind an internal tool that generates conference schedule websites with Claude has been writing its own design checklist from scratch. They have seen Anthropic's sample `<frontend_aesthetics>` system prompt snippet, which gives direction on typography, color and theme, motion, and backgrounds, and they want further reference material before settling on their wording.

Anthropic publishes a full frontend-design skill definition on GitHub. It lives in the `anthropics/claude-code` repository at this path:

```text
plugins/frontend-design/skills/frontend-design/SKILL.md
```

The direct address is https://github.com/anthropics/claude-code/blob/main/plugins/frontend-design/skills/frontend-design/SKILL.md. The team can read that definition next to the snippet while drafting their checklist. For a detailed guide to the topic, Anthropic also has a blog post on improving frontend design through skills, at https://www.claude.com/blog/improving-frontend-design-through-skills.